**Q: I've run API gateways for years, and we normally allowlist headers and normalize JSON bodies. Anything to leave alone for Claude Code traffic?**

Yes. An LLM gateway for Claude Code must forward three things unchanged, in both directions:

- the `anthropic-beta` header
- the `anthropic-version` header
- the request body

Claude Code features depend on each of these and break when the gateway fails to pass them through. If your header allowlist omits `anthropic-beta` or `anthropic-version`, add them. If a normalization step rewrites the body, disable it for this traffic. Error responses need similar treatment: return upstream errors unmodified, because Claude Code's automatic recovery matches on their wording.